# Lecture notes: first-version defaults for a Claude API agent

A developer starting an agent on the Claude API needs initial choices in two areas: which tools Claude can call, and how much effort it spends. Each area has a reasonable default and stated reasons to depart from it.

## Tool surface

The tool surface is the set of tools offered to Claude. The rule of thumb is to begin with bash, because a shell gives broad coverage at once. An action earns its own dedicated tool, with a name and typed arguments, when the harness that executes Claude's calls needs to do one of the following with it:

1. gate it,
2. render it,
3. audit it,
4. parallelize it.

*Example.* An agent answers questions about a large documentation folder and spends most of its run searching. Reason 4 applies. Exposing the searches as `glob` and `grep` tools lets the developer mark them parallel-safe, since they only read, and the harness can then execute several at the same time. Actions with none of the four needs stay in bash.

## Effort

Effort sets the balance between thoroughness and token efficiency on models that support the parameter:

```json
{ "output_config": { "effort": "medium" } }
```

The value `medium` is often a favorable balance. The reason to move to `max` is a task where correctness matters more than cost.

*Example, continued.* Everyday questions about the folder run at `medium`. A one-time job that must verify every documented command before a release justifies `max`.

## Summary table

| Area | Starting point | Change it when |
| --- | --- | --- |
| Tools | Bash | An action needs gating, rendering, auditing or parallelizing |
| Effort | `medium` | Correctness outweighs cost (use `max`) |